Volunteers upload bird-survey sheets, and an agent-written program starts a worker for each sheet. The developer's per-worker log has two bugs: some entries appear twice, and others never appear.

In Claude Managed Agents (beta), that program is a workflow and each worker is a thread of the workflow run. A thread's stream doesn't replay past events. Its event list can also be empty right after `session.thread_created`, because the server writes the thread's first event after that one. The fix is an order of operations: open the stream, then list, then skip streamed events whose `id` the list already returned. In Python:

```python
with client.beta.sessions.threads.events.stream(
    thread.id,
    session_id=session.id,
) as stream:
    seen = set()
    for event in client.beta.sessions.threads.events.list(
        thread.id,
        session_id=session.id,
    ):
        seen.add(event.id)
        print(event.type)
    for event in stream:
        if event.id not in seen:
            print(event.type)
```